**Where a session title ending in `(fork)` comes from**

When a session is copied in the Python Agent SDK with no name supplied for the copy, the SDK builds one from the original session and appends `(fork)`. To give the copied session a name of your own choosing, set the `title` parameter when you call `fork_session()`.

```python
from claude_agent_sdk import fork_session

session_id = "550e8400-e29b-41d4-a716-446655440000"
auto_named = fork_session(session_id)  # derived title followed by "(fork)"
named = fork_session(session_id, title="Try the OAuth approach")
```